Some Claude models require 30-day data retention. Calling one that falls outside an organization's legacy zero data retention (Legacy ZDR) arrangement makes the Claude API refuse the request, and the status code depends on the model family. With a Claude Mythos model, the refusal arrives as a 404 `not_found_error`. With the other retention-requiring models, the caller is told "In order to access this model, your organization or workspace must have data retention enabled." and the error is a 400 of type `invalid_request_error`.